**I'm on a long flight with no Wi-Fi and the `anthropic` crate already downloaded. Any way to look up which methods the Claude SDK has?**

Yes, the reference came along with the crate. Once the Anthropic Rust SDK is installed, its source sits on your disk under `~/.cargo/registry/src/`. Two places in it are worth opening. The file `api.md` lists every method in the SDK, and the `examples/` directory holds complete programs that show the calls in context.

Reading the installed copy has another benefit. The Rust SDK is in beta, and a minor release such as 0.1 to 0.2 can change its interface, so open the copy for the version that your project actually uses.